**Two files to bring across to the new Compose directory**

A correct `.env` and your settings file both have to reach the new directory in a Docker Compose upgrade of self-hosted Claude Managed Agents. A missing settings file produces no warning, only a server on defaults, so after a first attempt where the script failed or never ran, include `cp compose.config.yaml "<new-directory>/"`. For `.env`, work in the old Compose directory, in a terminal configured as for release preparation. Start the old containers with `docker compose up -d` so that they can be read. Then run `sh "<new-directory>/keep-names.sh" && cp .env "<new-directory>/"`, substituting the new directory's full path.